**Does the container exist once a Claude Managed Agents session is returned?**

That should not be assumed. Anthropic provisions a sandboxed container per session for the agent's tools to run in (with a `self_hosted` environment, the developer's own worker executes them), but holding a new session object is no sign that provisioning has happened. The call that returned the object, `sessions.create()`, resolved the session's resources and did not itself provision the sandbox.